Training questions, training tied to a threat, and a security awareness brief are the subjects named by three tools that Claude can use: `generate_training_questions`, `get_training_for_threat` and `get_security_awareness_brief`. They are offered besides a group of tools for interactive training sessions. Users get all of them from Defense.com Threat Analysis, the Claude marketplace plugin that connects Claude to a Defense.com portal.